**Finding patterns across a large body of customer research**

Reading interview transcripts, survey answers, support tickets and sales call notes one file at a time makes it easy to overlook trends that only appear across hundreds of data points. A marketing team facing that manual review can hand the whole collection to Claude, which examines every source at once. From the recurring behavior it finds, Claude writes customer personas (profiles of distinct customer types) that reflect real product usage instead of guesses about the audience.